**Q: Poptin's add-on is required before the signup skills in Shoptet Sales & CRO Skills - Automations.app will work, right?**

No. The Claude marketplace listing for Shoptet Sales & CRO Skills - Automations.app describes Poptin's add-on as optional, in these words: "Poptin’s add-on is optional for relevant signup workflows." Going by the listing, you can choose whether to use the add-on in those signup workflows, and it is not presented as a prerequisite. The plugin itself is a set of ten Shoptet skills, and opt-in capture is among the areas it lists, along with lifecycle email, conversion testing, and storefront audits.